**Comparison: three Claude Code articles from December 2026**

Anthropic published three articles within two weeks of December 2026 that approach AI-assisted software development from different angles. They differ in whose experience they draw on and in what they give the reader.

| Date | Title | What it offers |
|---|---|---|
| December 3, 2026 | "Understanding the business value of Claude Code" | Findings from an IDC study of four enterprises |
| December 8, 2026 | "Our PRs doubled every 45 days. Here's how code review kept up." | Anthropic's method for choosing which changes need a human reviewer, with results |
| December 17, 2026 | "The path to an AI-native SDLC: where and how to start" | Prerequisites and three starting steps |

The December 3 piece looks outward. IDC studied how four enterprises use Claude Code across the software development life cycle (SDLC) and the value they have realized. Anthropic sponsored that study and shared its findings.

Five days later the view turned inward. PRs are pull requests, the proposed code changes that go through review. Anthropic reported that it landed more than seven times as many changes across the Claude Code CLI and the Claude apps, while reverts, or undone changes, dropped by about two thirds.

The third article is prescriptive. It advised organizations getting started to agree on targets first, then to find their biggest bottleneck, and then to fix that bottleneck with one team.